**Q: I'm new to the AI Governance plugin in claude-for-legal and haven't tried policy-monitor yet. When I ask it about a proposed AI practice, what does the answer look like?**

Describing a proposed practice puts the ai-governance-legal policy-monitor skill in direct query mode, and the result is a document titled "AI Policy Check". It opens with a bottom line: POLICY UPDATE REQUIRED, ADVISABLE or NO UPDATE NEEDED. Sections follow on what's covered, what's missing, what conflicts, the use case registry and timing.

Each missing item quotes the current policy, or says "Silent". It then explains why the gap matters for a legal, reputational or expectation reason and gives suggested language for a named section of the policy:

```markdown
**Current policy:** [quote or "Silent"]
**What's needed:** [why this gap matters — legal, reputational, or expectation reason]

**Suggested language:**
> *Add to [section]:*
> "[Drafted text]"
```